Hana is a platform engineer whose company keeps some code on a self-hosted GitHub Enterprise Server and the rest on GitLab. She has been asked to put all of it under ongoing security scanning and wonders whether both hosts can be covered.

Claude Security, Anthropic's product for finding vulnerabilities in code, supports both. To set up its continuous monitoring, announced on October 21, 2026, she first creates a project. She then connects repositories: GitHub ones, including those on GitHub Enterprise Server, go through the Claude GitHub app, while GitLab and other Git providers connect with an access token. For each repository she chooses the branch and the scope to scan. The version with continuous monitoring is in public beta for Claude Enterprise customers.